Getting the value without having to think about it is the experience Chase Adams, VP of AI Engineering at Rocket Money, said his team is going for. A forgotten subscription or an odd-looking charge should be spotted and reported to the user directly, with no need to open a dashboard or interpret a graph. Adams set out this goal in Anthropic's Q&A about Rowan, the Claude-based assistant that Rocket Money users reach by text.